A support team lead is writing guidance for an automated agent and keeps thinking of the shopper who pleads, "Couldn't you bend the rules just this once?" She wants to know what the agent should say.

The `returns` skill, an agent instruction file in the support desk example of Anthropic's anthropics/single-agent-loop-kit repository, addresses this for the made-up company Tamberwick Home. The `start_return` tool does the checking, and the skill lists the sample policy so the agent can explain an outcome:

- Items can be returned within 30 days of delivery.
- Final sale items cannot be returned.
- An order that has not been delivered cannot be returned yet.

According to the skill, "There are no exceptions." If a customer asks for one, the agent should say plainly that it can't and name the rule that applies, such as the final sale rule for a final sale item.